**Seeing which hook is holding things up**

Platform developer Yuki has attached several hooks to her team's agent. A hook is custom logic that runs at a specific event in a session. The agent sometimes pauses, and she suspects a slow hook, so she has scattered log lines through each one.

The Claude Agent SDK for TypeScript can report hook activity in the message stream. Version 0.2.89 added the `includeHookEvents` option, which enables hook lifecycle messages for all hook event types. There are three such messages: `hook_started`, `hook_progress` and `hook_response`.

Yuki enables `includeHookEvents` and watches for those messages alongside the rest of the agent's output. Comparing when `hook_started` and `hook_response` arrive shows her how long a hook ran, and she no longer has to edit every hook to add logging.